**Telling Anthropic which organizations may use Claude on your network**

To allow one organization on a restricted network, the proxy sends that organization's UUID alone. To let a partner organization in too, it sends both UUIDs separated by a comma, leaving out any space. Two allowed organizations look like this:

```
anthropic-allowed-org-ids: 550e8400-e29b-41d4-a716-446655440000,6ba7b810-9dad-11d1-80b4-00c04fd430c8
```

The header carrying this list is named `anthropic-allowed-org-ids`, and it drives Tenant Restrictions for Claude on Enterprise plans and Console organizations.